A warehouse inventory assistant dates from Claude Opus 4.1. Its response handler recognizes only the handful of reasons for a reply ending that the team saw back then, and its lookup tool compares the product code from the model with a database key, character for character. The assistant is moving to Claude Fable 5.2 (`claude-fable-5-2`).

Two fixes apply when migrating from Claude Opus 4.1 or earlier. The first concerns stop reasons, the values in a Messages API response that say why generation ended. The handler needs branches for `refusal` and `model_context_window_exceeded`, so that neither falls through as an unknown value.

The second concerns the lookup. Code that exactly matches a tool call's string parameters has to allow for trailing newlines on Claude Fable 5.2. A product code followed by a newline would fail a strict comparison, so the tool can trim the trailing newline before comparing.